**I'm new to the claude-for-legal product-legal plugin. What goes at the very top of the file it writes for each matter?**

That file is `matter.md`, and the matter-workspace skill supplies a template for it. The template opens with a work-product header. That header follows the `## Outputs` part of the plugin config and differs by role, with `## Who's using this` in the practice-level CLAUDE.md as the place to look. The title and four fields come next:

```markdown
# Matter: [Client] — [short description]

**Slug:** [slug]
**Opened:** [YYYY-MM-DD]
**Status:** active
**Confidentiality:** [standard / heightened / clean-team]
```

The slug is the matter's short folder name. Status starts as active, and confidentiality is one of three levels: standard, heightened or clean-team.